# Worked Example: Giving a Support Channel Its Tools

A Claude Enterprise organization has a Claude Tag Bundle, a named set of access, called Support tools. An administrator wants Claude to use it in the support channel in Slack and attaches it with the Python SDK through the beta Claude Tag API.

Two IDs go into the request. The Bundle's ID starts with `capp_`. The channel's ID starts with `slch_`, and it is the Claude Tag API's identifier, which differs from Slack's own ID for the channel.

```python
client = anthropic.Anthropic()

target = client.beta.organization.claude_tag.bundles.targets.create(
    "capp_011CZkZjLP1cWxj5EtMmdgbq",
    target={
        "type": "slack_channel",
        "slack_channel_id": "slch_011CZkZmRt4vNq8sHbYw2KdX",
    },
)

print(target.id)
```

The response describes the attachment, which is known as a Bundle target:

```json
{
  "type": "slack_channel",
  "id": "btgt_011CZkZpBv9yQd6wKhAr8MnU1CZkZwPd5fSj8tMxUr3ZcH",
  "slack_channel_id": "slch_011CZkZmRt4vNq8sHbYw2KdX",
  "created_at": "2026-10-19T16:21:44Z"
}
```

The administrator records the `btgt_` value alongside the `capp_` value, since detaching the Bundle later calls for both IDs.

Because the target is a channel, Claude can use Support tools in that channel. A workspace target would have made it usable across the workspace, in public and private channels. Any sessions running in the support channel are told by Claude Tag that their access changed.

Suppose the administrator runs the same script a second time by accident. Attaching a Bundle where it is already attached returns the existing Bundle target, so the script prints the same `btgt_` ID.